**Q: I keep seeing Skills, Projects, MCP and subagents mentioned around Claude and can't tell them apart. Has Anthropic written anything that compares them?**

Yes. Anthropic published a guide titled "Skills explained: How Skills compares to prompts, Projects, MCP, and subagents," dated March 5, 2026. It is filed under two products, Claude apps and the Claude Platform. The guide treats these features as agentic building blocks and does three things: it explains each block, says when to use which one, and shows how to combine them into agentic workflows. It addresses people building workflows in Claude Code, people creating enterprise solutions with the API, and people working in Claude.ai. Anthropic notes that interest in how these components fit together has existed since Skills were introduced.